**Claude for Teachers and HIPAA configuration**

Claude for Teachers school and district organizations can't use HIPAA configuration, so no HIPAA option appears for them under Organization settings > Data and privacy. These organizations handle student data under the K-12 Terms of Service and the K-12 Data Processing Agreement, with FERPA-configured protections. "Claude for Teachers: your data and our terms" gives more information.